**I mix up Claude Code's /clear, /resume, /branch and /fork, and I've avoided /clear because I assumed it erases my project memory. Which does what?**

You can use `/clear` without that worry: it starts you fresh on a new task while keeping project memory. `/resume` goes the other way and returns you to an earlier conversation. The last two both start from the conversation you are in. `/branch` branches it so you can try a different direction, and `/fork` copies it into a new background session. So pick `/clear` for a new task, `/resume` for an old conversation, `/branch` to explore an alternative, and `/fork` when the copy should run in the background.